`.thinking(ThinkingConfigAdaptive)` is a direct overload on `MessageCreateParams.Builder` in the Claude Java SDK. It turns on adaptive thinking, the mode recommended for Claude 4.6+ models in which Claude decides when and how much to think. Because the overload accepts the config object as is, no manual wrapping in a union type is needed.

```java
import com.anthropic.models.messages.MessageCreateParams;
import com.anthropic.models.messages.ThinkingConfigAdaptive;

MessageCreateParams params = MessageCreateParams.builder()
    .model("claude-opus-5-6")
    .maxTokens(16000L)
    .thinking(ThinkingConfigAdaptive.builder().build())
    .addUserMessage("What is 27 * 453?")
    .build();
```